The read workflow in the `zoom-mcp/whiteboard` skill, part of the partner-built Zoom plugin for Claude, has three steps for Zoom's Whiteboard MCP (Model Context Protocol) server. First, use a user OAuth token that has the Whiteboard read scopes. Second, call `list_whiteboards` to discover the accessible whiteboards and confirm the correct `whiteboard_id`. Third, call `get_a_whiteboard` with that `whiteboard_id`.